A furniture store owner is puzzled: his ad dashboards take credit for far more sales than his customer database attributes to ads.

According to the ad-manager skill in Anthropic's Small Business plugin, ad platforms report more conversions than a CRM (the system holding leads and deals) for four reasons:

- View-through conversions, where someone saw the ad, did not click, and bought later.
- Cross-device attribution that the CRM cannot see.
- Attribution windows, often 7 days after a click and 1 day after a view.
- Each platform claiming the same conversion when a customer touched several ads.

That last point matters to him because he advertises in more than one place: a single buyer who saw ads on two platforms can be counted by both.